# How to Enable and Constrain Claude's Web Search in Python

These steps follow the setup taught in the Claude Academy course "Claude with Google Cloud's Vertex AI". They turn on Claude's built-in web search tool and place two limits on it.

**1. Write the schema.** The schema is the object that enables the tool. It requires three fields: `type`, set to `"web_search_20250305"`; `name`, set to `"web_search"`; and `max_uses`.

```python
web_search_schema = {
    "type": "web_search_20250305",
    "name": "web_search",
    "max_uses": 5
}
```

**2. Set the search ceiling.** The number in `max_uses` is the most searches Claude can perform. A cap matters because Claude might look at its first results and then run follow-up searches. Limiting the count prevents excessive API calls. The example above allows five.

**3. Restrict the domains if source quality matters.** Add the `allowed_domains` field, a list of the domains that searches are limited to:

```python
web_search_schema = {
    "type": "web_search_20250305",
    "name": "web_search",
    "max_uses": 5,
    "allowed_domains": ["nih.gov"]
}
```

This restriction is particularly useful when you want authoritative sources. In an app that answers exercise questions, `["nih.gov"]` keeps Claude on a trusted government health site and away from random fitness blogs whose information may be unreliable.

**4. Add the schema to the tools list of your request.** The two limits control different things: `max_uses` governs how many times Claude searches, and `allowed_domains` governs where it looks.